Mid-session credential refresh is the part of in-app AWS sign-in that renews a session's short-lived AWS credentials in Claude Desktop on 3P with Amazon Bedrock. Ahead of every turn, the app looks at when the current AWS credentials expire. If that moment is near, it exchanges the stored IAM Identity Center token for a new set of credentials, and it does so silently.